**`insert_line: 0` from Claude's text editor tool: bug or valid?**

*Files have no line zero, so I was going to reject it. Also, does the text go before or after the numbered line?*

It is valid. In the Claude API text editor tool (`text_editor_20250728`), the `insert` command takes `path`, `insert_line` and `insert_text`, and it places `insert_text` after line `insert_line`. A value of `0` means the beginning of the file:

```json
{"command": "insert", "path": "app.py", "insert_line": 0, "insert_text": "import os\n"}
```

That call puts `import os` at the top of `app.py`. With `insert_line` set to `3`, the text would follow line 3. Your code performs the edit, because the tool is client-executed, and it should first resolve the untrusted `path` and confirm that it stays within the project root.